**Decision Guide: Where a Piece of Documentation Belongs in a Command's Comment Block**

The documentation-patterns reference in the command-development skill of the plugin-dev plugin (anthropics/claude-plugins-official) documents a Claude Code slash command inside an HTML comment in the command file. The comment begins with the metadata fields COMMAND, VERSION, AUTHOR and LAST UPDATED and continues with eight sections. The questions below match each kind of information to its place.

**Does it explain why the command exists?** Put it in PURPOSE, which covers the problem solved, the use cases, and when to use the command versus when not to.

**Is it the basic syntax?** USAGE holds the invocation pattern, which arguments are required and which are optional, and default values.

**Does it describe one argument in detail?** That belongs in ARGUMENTS, where every argument is described with type information, valid values or ranges, and defaults.

**Is it a concrete invocation?** EXAMPLES collects these, covering common use cases, edge cases and expected outputs.

**Must it be in place before the command runs?** REQUIREMENTS lists prerequisites: dependencies, permissions and environmental setup.

**Does it point to another command?** RELATED COMMANDS names similar commands, complementary commands and alternative approaches.

**Is it something that goes wrong?** TROUBLESHOOTING records known problems along with solutions and workarounds.

**Does it concern a difference between versions?** CHANGELOG keeps the version history: what changed when, with breaking changes highlighted and migration guidance included.

Defaults come up under both USAGE and ARGUMENTS in the reference. The first mentions them as part of the basic syntax, and the second as part of the detailed description of each argument.